**The 5-hour cap and the 7-day cap together**

The 5-hour cap and the 7-day cap are the two spend caps in Claude for Government, each limiting what one organization can spend on self-managed seat tiers from its billing account. Both apply at the same time. Once either cap is reached, the organization's usage is refused until that window resets, even if the other cap still has room.